A developer building a meeting-notes tool turns transcripts into JSON action items. While filling in the project's architecture notes, he wants to record accurately what happens to a transcript and to Claude's answer after a request finishes.

The tool uses structured outputs on the Claude API's `/v1/messages` endpoint, which make Claude's responses follow a schema. The feature is eligible for zero data retention (ZDR). Eligibility is qualified, and restrictions apply to Covered Models.

Under ZDR, prompts and responses aren't kept beyond the API response, with two exceptions. A model's own data retention requirements may apply, and data may be retained where needed to comply with law or combat misuse. His notes should list both exceptions and record whether the chosen model is a Covered Model. They should also treat the JSON schema separately, because it is cached for up to 24 hours since last use.